Keeping agents away from the latency-critical path is part of Anthropic's advice for market makers and high-frequency trading firms that use Claude. The work distinctive to these firms, as Anthropic describes it, is forensic examination of logs and tick data. Suggested first uses of Claude are post-trade analysis, incident investigation and engineering. Anthropic gives this guidance in "The AI Investment Firm," in its table of implementations by strategy.